**Timeline: from payroll run to posted books**

The payroll-prep skill in Anthropic's small-business plugin (GitHub repository anthropics/knowledge-work-plugins) has a Books Sync reference on posting payroll to the ledger. Its steps fall in this order.

**Before the run is submitted.** Nothing is posted. The proposed run and the run that actually happened differ any time the owner edited a line at the last step, so an entry built on the proposal will not reconcile to the bank.

**After the run is submitted.** Claude gathers the final figures, pulling them from the payroll provider where possible. If the owner ran payroll manually, Claude asks the owner to confirm the final gross and tax amounts before anything posts.

**At posting.** The entry goes through the ledger's connector when that connector has a journal-write path. Otherwise Claude hands a balanced entry to the owner or bookkeeper to key in. Which ledgers accept a post through their connector changes by release, so Claude is to check before promising it and is never to name one ledger as the entry's expected home.

**After posting.** A reconciliation check covers four points:

1. Total debits equal total credits.
2. Net pay in the entry matches the payroll provider's actual bank debit.
3. Job-allocated hours sum to total paid hours, minus whatever went unallocated.
4. The entry lands in the period of the pay date, not the period end.

**At the close.** Claude reports plainly on three things: what was posted in wages, employer taxes and cash; how much was allocated to jobs and how much was unallocated; and whether the entry balances and matches the provider's debit. If any of the three fails to line up, it "gets said out loud, not smoothed over."